A flower wholesaler quotes event orders with Claude Sonnet 5 and answers stock questions with Claude Haiku 5.5. Both services make the model call a price lookup on every turn, and both submit bulk jobs overnight. The team wants everything on Claude Sonnet 5.6.

Beyond the steps every starting model takes, these two share three:

1. Use `auto` with strict tools in place of forced tool use, which is what the mandatory price lookup relies on.
2. Replace any advisor that Claude Sonnet 5.6 rejects, and expect encrypted advice.
3. Cap batch requests at 128,000 output tokens.

The paths then split. The quoting service, coming from Claude Sonnet 5, replays stored conversations through the account that produced them. The stock service, coming from Claude Haiku 5.5, applies any step that changes its system prompt or tools in new conversations.